**Splitting tools into public and protected**

Building lazy authentication for a Claude connector starts with sorting the MCP server's tools into two groups: those anyone may call, and those that act on the signed-in user's data. The first group is reachable by Claude before sign-in, which is why it must be limited to tools that are safe with no identity attached; public catalog browsing qualifies. In the example Express server, written in TypeScript, `list_products` stays public, while `get_my_orders` is protected by being listed in the `PROTECTED_TOOLS` set:

```ts
const PROTECTED_TOOLS = new Set(["get_my_orders"]);
```